Anthropic's sample "Utility scripts" section shows how an Agent Skill on Claude Platform can describe its pre-made scripts to Claude. Every entry has a bolded script name, a brief purpose and a bash command. The entry for `analyze_form.py`, run as `python scripts/analyze_form.py input.pdf > fields.json`, also displays the output format, which is JSON keyed by field name with `type`, `x` and `y` values. Another entry looks like this:

````markdown
**validate_boxes.py**: Check for overlapping bounding boxes

```bash
python scripts/validate_boxes.py fields.json
```
````